**Giving a Claude Code subagent its own permission mode**

By default, a custom subagent in Claude Code takes on whatever permission mode the main conversation is in. To request a different one, add `permissionMode` to the subagent's frontmatter, as in this line:

```yaml
permissionMode: acceptEdits
```

Six config values are accepted: `default`, `acceptEdits`, `auto`, `dontAsk`, `bypassPermissions` and `plan`. Anyone looking for Manual mode should write `default` or its alias `manual`. Whether the requested value takes effect still depends on which mode the main conversation is in.